**Update: changing the file selection for a repository**

**Update** is the control in Claude's GitHub integration that applies a new choice of files and folders for a repository already added to a project.

1. Open the project.
2. In your project knowledge, select the repository.
3. Select the files and folders you want Claude to read.
4. Select **Update**.